The spring sale email for Priya's plant nursery went out last week. Now she has to plan the next one, and she would like to base it on how customers responded instead of guessing.

Because she sent it with Migma, the email marketing plugin for Claude, she can ask for the results in the conversation. Four measures are available on request: delivery, opens, clicks and bounces. Claude then turns the strongest signals into the brief for her next email, the brief being the starting instructions for what that email should do. Priya asks for the four measures on the spring campaign and works from the brief that Claude produces. Migma's listing says that each campaign teaches something and that the next one starts smarter.